# Why user-added MCP servers can stop loading in Code sessions

When MCP servers that users added to Claude Code no longer load in Code sessions of Claude Desktop on third-party (3P), a combination of settings can be the cause. One part is the merge of Claude Desktop's policy with the Claude Code policy, which comes from `parentSettingsBehavior` set to `"merge"` in Claude Code managed settings. The other part is either of two conditions: a server is listed in `managedMcpServers`, or `allowedPluginMcpServers` is set. With both parts present, Code sessions leave the user-added servers out, so this effect needs a check before the merge is rolled out.